Kwame is writing the part of his Model Context Protocol (MCP) server that hands back a source file when a client asks for it, and his first draft simply returns the raw string. He needs the proper shape.

A client fetches a resource with `resources/read`, and this example response follows the MCP 2026-07-28 specification:

```json
{
  "jsonrpc": "2.0",
  "id": 2,
  "result": {
    "resultType": "complete",
    "contents": [
      {
        "uri": "file:///project/src/main.rs",
        "mimeType": "text/x-rust",
        "text": "fn main() {\n    println!(\"Hello world!\");\n}"
      }
    ],
    "ttlMs": 60000,
    "cacheScope": "private"
  }
}
```

The file's body goes in `text`, inside an item of the `contents` array that also holds `uri` and `mimeType`. Next to the array sit `"resultType": "complete"` and two caching fields, `ttlMs` and `cacheScope`, set to 60000 and `"private"` in this example.